# Code review: a first `marketplace.json` for Claude Code

A teammate opened a pull request that adds a Claude Code plugin marketplace, which is a directory whose `.claude-plugin/marketplace.json` file lists plugins and their locations. The plugin sits at `my-marketplace/plugins/my-first-plugin`. The draft file has two mistakes:

```json
{
  "name": "my-marketplace",
  "plugins": [
    {
      "name": "my-first-plugin",
      "source": "./../plugins/my-first-plugin"
    }
  ]
}
```

**Comment 1: `owner` is missing.** The marketplace file requires three top-level fields: `name`, `owner`, and a `plugins` array. Each object inside `plugins` is called a plugin entry, and it needs its own `name` and a `source`. The entry here has both, so only `owner` must be added.

**Comment 2: `source` starts from the wrong directory.** The author counted from `.claude-plugin/`, where the file is saved, and climbed out with `..`. Claude Code reads the path from the marketplace root, meaning the directory that contains `.claude-plugin/`. That root is `my-marketplace/`, so the value should be `./plugins/my-first-plugin`. A path containing `..` is reported as invalid during validation.

**Suggested replacement** for `my-marketplace/.claude-plugin/marketplace.json`:

```json
{
  "name": "my-marketplace",
  "description": "Plugins for my team",
  "owner": {
    "name": "Your Name"
  },
  "plugins": [
    {
      "name": "my-first-plugin",
      "source": "./plugins/my-first-plugin",
      "description": "A greeting plugin to learn the basics"
    }
  ]
}
```

**Comment 3: validate before asking for another review.** Point the validator at the marketplace directory:

```bash
claude plugin validate ./my-marketplace
```

It examines the JSON syntax, the required fields, and every plugin entry in the file. With the replacement above, the final line of output is `✔ Validation passed`.